Three products have stable session retrieval in Anthropic's Compliance API: Cowork, Claude Code, and Claude for Microsoft 365. For them, the local and remote session endpoints are stable. A session from Claude Science, Claude Tag, Claude in Chrome, the new projects experience, or a Claude add-in for Google Docs, Google Sheets, or Google Slides is covered at a different level, which is beta.